**Two headers to drop when traffic goes through a Google Cloud project**

Remove `x-api-key` and `anthropic-workspace-id` from the request: neither should be sent when you reach Claude through `claude.googleapis.com`. A Google access token in an `Authorization: Bearer` header handles authentication, and the workspace ID is written into the URL path. The third change is the address itself, where a project-scoped base URL replaces `https://api.anthropic.com`. Those three adjustments (base URL, authentication, workspace) turn a Claude API request into one for Claude Models on Google Cloud (Anthropic managed).